**The Zoom plugin and its "Authentication Flow Pattern" guide**

The Zoom plugin is a Claude plugin kept under `partner-built/zoom-plugin` in Anthropic's `knowledge-work-plugins` GitHub repository. Its README describes it as a plugin for planning, building and debugging Zoom integrations. Among its skills is `meeting-sdk`, which includes a document titled "Authentication Flow Pattern" at `skills/meeting-sdk/windows/examples/authentication-pattern.md`. That document is a guide to authenticating with the Zoom Windows SDK using JWT (JSON Web Token) tokens, and it contains a flow sequence, a state machine and a complete C++ example.